Organization settings > Capabilities is where Claude Team and Enterprise owners set the network access level for code execution and file creation, the feature that lets Claude run code to build files. After enabling the feature, an owner picks one of four options: Allow network egress toggled off, network egress to package managers only, network egress to package managers and specific domains, or All domains. With the specific-domains option, each domain is added individually to a whitelist.